# Decision Guide: Planning an App on the Zoom Video SDK for Web

The questions below draw on the Video SDK for Web reference that ships in the Zoom plugin, a partner-built Claude plugin in the GitHub repository anthropics/knowledge-work-plugins.

**Does the project need its own video interface?** If so, the SDK fits that purpose. The reference describes it as enabling fully customized browser video applications on Zoom's infrastructure, where UI, branding and user experience stay under the developer's control.

**Are the prerequisites in place?** The team needs Video SDK credentials, obtained by signing in to the Zoom Marketplace (marketplace.zoom.us), along with an SDK Key and Secret. The app needs a modern browser, meaning Chrome, Firefox, Safari or Edge.

**Will the SDK load from Zoom's CDN?** The domain `source.zoom.us` can be blocked by some networks and ad blockers.
- In a managed environment, allowlisting the domain is the preferred answer.
- If a fallback is needed, a mirrored or self-hosted copy of a file such as `https://source.zoom.us/videosdk/zoom-video-1.12.0.min.js` is an option only when it is permitted and versions can be kept in sync. That copy has to be refreshed with new SDK releases.

**Will several participants appear on screen?** Favor a single rendering pipeline or control over one independent renderer per person. Add videos a few at a time, measure CPU/GPU usage, and consider lower-quality subscriptions for non-active speakers. The reference notes that these points recur in forum threads about high CPU, freezing and Safari/Firefox rendering.

**Will people join from mobile Safari or lower-end devices?** Plan for the media stream's `isSupportMultipleVideos()` method to return false there, and have the app degrade gracefully when it does.